**Q: I assumed a 403 always means bad IAM. Is there any other cause when calling Claude Opus 5.6 through Agent Platform?**

Yes, there is a project-level condition apart from roles. On Claude Models on Google Cloud (Google managed), a request for Claude Opus 5.6 (`claude-opus-5-6`) comes back with a 403 error unless the Google Cloud project meets one of two conditions:

- data sharing is turned on, or
- zero data retention is approved for that model.

Either one is enough. When neither holds, granting more IAM roles won't clear the error. The calling identity still needs a role that includes `aiplatform.endpoints.predict`, which is a separate prerequisite, so check both the role and the project's data setting before you retry the call.